# A Windows developer's day with Claude Code 2.1.85

This walkthrough follows a developer on Windows through features that Claude Code shipped in versions 2.1.84 and 2.1.85, both dated March 26, 2026.

**Morning.** She clicks a deep link, a `claude-cli://` URL that opens Claude Code, in the form `claude-cli://open?q=…` with a pre-filled prompt. It opens in her preferred terminal. Before 2.1.84, deep links opened in whichever terminal came first in the detection list. The prompt is long, and a "scroll to review" warning appears. Version 2.1.85 added that warning for long pre-filled prompts when it extended deep link queries to as many as 5,000 characters.

**Mid-morning.** Her build scripts are written for PowerShell, so she opts in to the PowerShell tool. Version 2.1.84 added it for Windows as an opt-in preview, which means it had to be turned on deliberately.

**Before lunch.** She looks for `/voice` and finds no such entry. Version 2.1.84 started hiding slash commands that are unavailable for the current auth setup, with `/mobile`, `/chrome` and `/upgrade` among the other examples.

**Noon.** A background bash task reaches an interactive prompt and waits for input. After about 45 seconds a notification surfaces, a behavior that 2.1.84 introduced for background bash tasks that appear stuck this way.

**Afternoon.** Meetings keep her away for an hour and a half. On her return, the idle-return prompt from 2.1.84 suggests running `/clear`. It targets users returning after 75 or more minutes and reduces unnecessary token re-caching on stale sessions.